**The boundaries of sensitivity label blocking in Claude**

Microsoft Purview sensitivity labels are labels that Microsoft 365 files and email can carry. Under a public beta for Enterprise plans, announced by Anthropic on November 18, 2026, an organization can pick some of these labels, and Claude won't read the content of files and email that carry them. Anthropic qualifies this as best-effort, and the stated limits fall into four groups.

The first group concerns kinds of content. Teams messages, calendar events, transcripts, and SharePoint pages are not covered by the block.

Descriptive details form the second group. What the block withholds is content, so a blocked file's name can still turn up in file listings and search, as can a blocked email's subject, sender, and date.

A third group involves places where labels go unchecked. Claude for Outlook can't check labels on messages in shared and delegated mailboxes. When someone uploads a file to Claude, or when Claude Cowork reads a file locally, no label check takes place.

The last group follows from the labels themselves. Because the block relies on what Microsoft and the document report, content with a missing or incorrect label may get through. Anthropic states that the feature "supplements, and does not replace, your organization's own data protection controls."